**A standing preference that didn't carry over**

A grant writer using Cowork in Claude Desktop tells Claude to note in the session's CLAUDE.md file that she wants British spelling. In the past, an edit like that also reached her global instructions. This time she checks them and the new line isn't there.

The link between the two was cut on 2026-11-10. Claude Desktop v5.1231.0 changed Cowork so that edits Claude makes to a session's CLAUDE.md no longer update the user's global instructions. Asking Claude to rewrite that file is therefore no longer a way to change them.

To make British spelling part of her global instructions, she opens Settings and makes the change there.